**One added sentence, and the whole conversation is reprocessed**

A developer appends "Keep replies under three paragraphs" to the top-level `system` field of a Claude Messages API request and finds that neither the system prompt nor any cached turn was read from cache. Position explains it. Tool definitions are hashed first, system text second and the message history last, and reuse demands an exact byte-level match with a recent request as far as the cache breakpoint. An edit that early breaks the match for all that follows. This is the prefix-matching rule of prompt caching.